**Q: With the Windows Zoom Video SDK, `onUserJoin` seems like the natural place to subscribe to a newcomer's video. That's where it should go, yes?**

It looks natural, but it is a common mistake. According to the video-sdk skill of the partner-built Zoom plugin (in Anthropic's knowledge-work-plugins repository), the video is not ready when `onUserJoin` fires, so calling `subscribeWithView` on the user's video canvas there causes an error. Wait for the `onUserVideoStatusChanged` delegate callback and confirm that the video is on before subscribing:

```cpp
// WRONG - video not ready
void onUserJoin(...) {
    user->GetVideoCanvas()->subscribeWithView(hwnd, ...);  // Error!
}

// CORRECT - wait for video status
void onUserVideoStatusChanged(...) {
    if (user->GetVideoPipe()->getVideoStatus().isOn) {
        user->GetVideoCanvas()->subscribeWithView(hwnd, ...);
    }
}
```